A consultant in Lyon prepares a catalog of Claude Code plugins for his clients and names it `outils-équipe`. Claude Code answers with this error:

```text
Marketplace name impersonates an official Anthropic/Claude marketplace
```

He had no intention of imitating anyone, but the rule for plugin marketplace names covers two cases. Claude Code rejects names that impersonate an official marketplace, such as `official-claude-plugins` or `claude-plugins-v2`, and it rejects any name containing a non-ASCII character. The `é` triggers the second case.

The fix is to change the `name` key in `marketplace.json`, the file that defines the marketplace, to an ASCII spelling such as `outils-equipe`. The rule also reaches existing setups: a marketplace already registered under such a name stops loading, along with its plugins.